**Decision guide: picking tools on Claude Models on Google Cloud (Anthropic managed)**

A team building a tool-using application on Claude Models on Google Cloud (Anthropic managed), the Anthropic-run Claude API reached through a Google Cloud project, can sort its choices by need and by beta status.

*Does the application need the web?* The web search tool and the web fetch tool are both offered, each with dynamic filtering. Web domain restrictions are supported as well.

*Does it work with shells, files or code?* The bash tool, the text editor tool and the code execution tool are available.

*Does it operate a computer or a browser?* The computer use tool and the browser use tool carry no beta label. The browser and computer use SDK toolsets, however, are in beta.

*Does it need memory, tool discovery or an advisor?* The memory tool and the tool search tool are available. Memory tool helpers and the advisor tool are beta.

*Does it define its own tools?* Custom tools work, async tools included, along with forced tool use, parallel tool use and programmatic tool calling. The tool runner is beta, and so are the MCP connector and the client-side MCP helpers.

*Must output have a set structure?* Structured outputs are supported, covering strict tool use and typed structured output helpers.

*Are skills wanted?* Agent Skills come in both forms, custom and pre-built.

*Will conversations run long?* Context editing, threshold compaction and on-demand compaction are all beta, as is the tool runner compaction helper that accompanies on-demand compaction. Message threads, Resumable Messages, mid-conversation tool changes and turn-scoped system messages are beta too, while mid-conversation system messages have no beta label.

Confirm each choice against the **Availability** section of its feature page, which names the models that support it.